The ID of the User appears twice in the schema of the Anthropic Terraform provider's workspace membership resource, `anthropic_workspace_member`. It appears once as an input, the required argument `user_id`, and once as a value that can be read but not set. That second place is the String attribute `id`, the sole entry in the resource's read-only list. The block below therefore sets `user_id` and has no `id` line.

```terraform
resource "anthropic_workspace_member" "example_workspace_member" {
  user_id        = "user_01WxYzAbCdEfGhJkMnPqRsTu"
  workspace_id   = anthropic_workspace.example_workspace.id
  workspace_role = "workspace_user"
}
```